An application on the Claude API that uses `web_search_20250305` or `web_fetch_20250910` is running a current version and has reason to move only when it wants a newer capability. Wanting response-inclusion control points to `web_search_20260318` or `web_fetch_20260318`. A cache-bypass option for fetching was introduced by `web_fetch_20260309`. Dynamic content filtering first appeared in `web_search_20260209` and `web_fetch_20260209`.